**Q: Our 8D evidence mentions the steel supplier and a job we ran for a different client on the same cell. What will the Claude for Manufacturing root-cause-capa skill do with those?**

Both come out of the customer-facing 8D, the corrective-action report that goes to the customer. The skill removes any other customer's name, part, program or order that appears in the evidence. It also removes supplier identity, which it describes as often commercially sensitive and sometimes contractually protected.

Its own examples for the D4 evidence show the result. "LOT-77219 from Example Steel" becomes "the implicated material lot", and "same cell that ran 4402 for Example Medical" becomes "the same cell". Each change is listed with its reason for the quality owner to review.